A research assistant in a marine biology lab has been asked whether Claude can dig up the team's past Zoom calls and the materials that came out of them. She wants exact tool names to put in her note to the lab head.

The Claude marketplace listing for the Zoom for Claude connector names its tools. Four of them concern finding meetings and their materials:

```
search_meetings
recordings_list
get_meeting_assets
get_recording_resource
```

Three more tools sit alongside these:

```
search
search_describe_capabilities
ask
```

The names line up with what the connector is described as doing: searching meetings in natural language, retrieving meeting assets such as AI summaries, docs, recordings, and whiteboards, and accessing recording resources including transcripts, summaries, next steps, and playback links. Her note can list `search_meetings` and `search` as two separate tools.